**Order of events in a hiring-screener run**

The hiring-screener skill belongs to Anthropic's Small Business plugin in the anthropics/knowledge-work-plugins repository. Its rubric rules place the work in a definite sequence.

**First, before any resume is opened.** The rubric is settled. It is the list of things the job actually requires, and it is the only yardstick for everything that follows. The skill tells Claude not to read resumes until it exists, because a rubric written after seeing the candidates ends up fitted to whoever looked good, which is backwards and impossible to defend later.

**Second, while the rubric is drafted.** Each criterion is worded so that it can be checked against a resume, since vague ones get scored on impressions. "Strong communicator" is rejected as unmeasurable and as a stand-in for writing polish, which in turn stands in for schooling. The skill prefers "Has worked directly with commercial customers on site — scheduling, explaining work, handling complaints."

**Third, as resumes are read.** Every criterion gets a rating on a four-point scale; the skill regards more granularity as false precision from a one-page document. Clear evidence at or above the role's needs rates a 3, evidence of something close or adjacent a 2, little but uncontradicted evidence a 1, and absent or contrary evidence a 0. A criterion that cannot be assessed from the submission gets a dash.

**Fourth, when totals are calculated.** The same formula serves all candidates: each scored criterion contributes score ÷ 3 × weight, so a 3, 2, 1 or 0 earns all, two-thirds, one-third or none of its weight. Dashes are left out of both numerator and denominator, which keeps a missing fact from acting like a zero. The result is reported as a percentage of the weight actually assessed.